`find_learning_components_from_standard` is a Learning Commons Knowledge Graph call that returns the granular learning targets making up a standard.

```
find_learning_components_from_standard(caseIdentifierUUID)
```

Its argument is the identifier stored when the standard was resolved. The k12-check-for-understanding skill in anthropics/k12-teacher-skills treats these learning components as candidate scope anchors for a formative math check, and it has Claude review all of them, since the first one returned is not the most assessable.